**8KB, one certificate, no private key: rules for a tunnel's PEM value**

Three constraints apply to the PEM text used to attach a CA certificate to a tunnel through the Anthropic Terraform provider. Its size may not exceed 8KB, it has to hold exactly one X.509 CA certificate, and private-key material is not allowed in it. Swapping in a different certificate causes the resource to be destroyed and re-created. The argument that carries this value is `ca_certificate_pem` on `anthropic_beta_tunnel_certificate`, often set as `ca_certificate_pem = var.tunnel_ca_pem`.